`/upgrade` is a slash command added in Claude Code 1.0.11 for smoother switching to Claude Max plans. Version 1.0.11 also made Claude Code, Anthropic's terminal coding tool, usable with a Claude Pro subscription. Claude Max support was older: it had arrived in version 0.2.96, so Max subscribers could use the tool before Pro subscribers could.